# Deploying Claude Desktop for Windows: the basic model

Claude Desktop reaches a Windows machine in one of two ways. A person can run the installer from the download page, or an administrator on a Team or Enterprise plan can deploy the app automatically across the organization and control installations and updates centrally. Central deployment uses MSIX packages, delivered through Microsoft Intune, SCCM, Group Policy, or PowerShell. When the rollout must be silent, with no user interaction, the MSIX goes directly into the enterprise management tool.

The individual route depends on privileges. Getting every feature, Claude Cowork included, takes administrator rights, and the user sees a Windows UAC prompt while installing. Someone without admin access can still install Claude, but Cowork on desktop will be missing.

On the managed route, the scope of the install is what matters. The Claude MSIX is packaged as a per-user application, so the two PowerShell commands give different results:

```powershell
# Registers Claude for the current user only
Add-AppxPackage -Path "Claude.msix"

# Stages Claude machine-wide
Add-AppxProvisionedPackage -Online -PackagePath "Claude.msix" -SkipLicense -Regions "all"
```

After the second command, every user on the device can use Claude, including standard users who hold no admin rights.

Cowork has one more prerequisite on Windows: the Virtual Machine Platform feature. Most endpoint management solutions can automate its installation, and it can also be turned on by hand:

```powershell
Enable-WindowsOptionalFeature -Online -FeatureName VirtualMachinePlatform -All -NoRestart
```

The feature becomes active only once the machine has restarted. Since `-NoRestart` suppresses the automatic restart for silent deployment, the administrator has to schedule one in the management tool.